**Anatomy of a tunnel certificate record in the Anthropic Terraform provider**

The `anthropic_beta_tunnel_certificates` data source, part of the public beta Anthropic Terraform provider, describes each certificate with one entry in its `items` list. An entry has six attributes, and all six are read-only strings: `id`, `tunnel_id`, `fingerprint`, `created_at`, `expires_at` and `archived_at`. They fall into three groups.

*Identity.* The `id` attribute is the unique identifier for the certificate and begins with the prefix `tcrt_`. Its companion, `tunnel_id`, holds the ID of the tunnel that the certificate is registered against. The first names the certificate and the second names where it is registered.

*Content.* The `fingerprint` attribute is a SHA-256 fingerprint computed over the certificate's DER encoding. It is written in hexadecimal, with lowercase letters.

*Time.* The remaining three attributes are datetime strings in RFC 3339 format. `created_at` records when the certificate was registered. `expires_at` gives the moment at which the certificate expires, and it is `null` for a certificate that does not expire. `archived_at` records when the certificate was archived, and it is null as long as the certificate is still in the trusted set.

The two nulls carry different meanings. A null `expires_at` says that there is no expiry, while a null `archived_at` says that the certificate remains in the trusted set. An entry in which both are null therefore describes a certificate that has not been archived and does not expire.